**`federated-ci-gitlab` and `federated-ci-hcp-terraform` (Anthropic Terraform provider)**

`federated-ci-gitlab` and `federated-ci-hcp-terraform` are two Organization examples in anthropics/terraform-provider-anthropic. The first, `federated-ci-gitlab`, creates a workspace and a service account that GitLab pipelines can act as. The second, `federated-ci-hcp-terraform`, creates a workspace and a service account for HCP Terraform runs on a self-hosted agent to act as. Both need an `org:admin` profile. They are counterparts of the `federated-ci` example, which does this for GitHub Actions workflows.